The offline installer for Claude Desktop on third-party (3P) ships with two components built in: the VM workspace bundle and the Claude CLI binary. Both are verified against checksums compiled into the application, so sessions can start without any connection to Anthropic. A standard install differs because it fetches those same two components from `downloads.claude.ai`. The offline installers are much larger than the standard ones.